An advertising agent spent a client's weekend budget although nobody had typed a word. Its code unlocked the `buy_ads` tool whenever the newest message had the `user` role. Earlier, Claude had ended its turn by proposing the purchase while an audience forecast was still being computed.

The forecast ran through async tools on the Claude Messages API. Its call first got a `tool_result` with `status: "running"`. After Claude ended its turn, the application sent the finished forecast in a new `user` message that held only the late result. That is the normal way to continue, but the application wrote that message and the user didn't. It must not be counted as approval of a risky call in Claude's next response. The `buy_ads` function should refuse until the application's own records hold an approval entered by the client.